Sixty contracts to review in parallel are more than a Claude Managed Agents (beta) roster can take on together, because a session holds only 25 child threads at the same time. Delegating through the roster, the agents listed in `subagents.predefined_agents`, would mean batching the contracts. Any task whose pieces outnumber that 25-thread capacity belongs in a workflow run, where the server executes a multi-agent program that the agent wrote. The feature that provides runs is dynamic workflows.